**What happens when a student asks for a rewrite**

A polite refusal, paired with an offer of more specific structural feedback, is what a student gets after asking the writing skill of Anthropic's claude-for-legal Law Student Plugin to rewrite a draft. The skill will look at any draft, supplied as a path or pasted in, and identify its weaknesses, yet the rewriting stays with the student in every case. Among the plugin's skills that deliberately withhold answers and drafts, the README ranks this one strictest. It is `/law-student:legal-writing [path-or-paste]`.